The Claude marketplace listing for the Shortcut plugin offers five sample requests. A user can ask Claude what's left in the current sprint, or have it find the open bugs assigned to that user. Claude can also be asked to file a story from a bug report and add it to the current sprint, to summarize the discussion on a story, or to draft release notes from everything the team finished this week.